**Getting your Kubernetes settings and images ready for a new release**

For a new release of self-hosted Claude Managed Agents to run on Kubernetes with your configuration, it needs fresh images and your values files. Some existing sessions still rely on the previous sandbox image, so don't remove it when you push the new ones, which are built from the extracted archive and tagged with its release number. Your configuration moves over as copies placed in the archive's top directory: every sandbox values file (for example `cma-values.yaml`) plus `cma-server-values.yaml`.